While drafting safety rules for a warehouse procurement agent that runs on weekends with no supervisor, a developer considers requiring approval for all outside communication. The agent's job involves asking the receiving team about deliveries and asking finance for cost codes.

A rule that broad can stall routine work on Claude Fable 5.2. Anthropic tested simulated tasks in which nobody was there to approve. A rule listing "sending messages to people outside this conversation" among the steps needing approval led the model to hold back about half of its routine requests to colleagues and other teams.

Approval rules in the system prompt should therefore be specific about which actions need double-checking. The developer could require approval for placing a purchase order or cancelling a supplier contract, and leave ordinary questions to coworkers off the list.